**Reference note: empty project and tag fields across SDK languages**

Rows from the Usage and Cost Analytics API on Claude Platform have a project field and a tags field. Reporting by project and project tag is in beta under the header `analytics-usage-cost-2026-08-24`, and anyone debugging it through an SDK or the `ant` CLI should begin by making sure that the tool is the latest version.

Both fields depend on grouping. The project field stays empty on all rows until the request groups by it, and the tags field stays empty on all rows until the request groups by a tag. Names and empty values vary by language.

| Language | Project field | Empty project | Tags field | Empty tags |
| --- | --- | --- | --- | --- |
| Base form | `claude_project_id` | `null` | `tags` | `null` |
| Python | `claude_project_id` | `None` | `tags` | `None` |
| Ruby | `claude_project_id` | `nil` | `tags` | `nil` |
| Java | `claudeProjectId` | `Optional.empty()` | `tags` | `Optional.empty()` |
| PHP | `claudeProjectID` | `null` | `tags` | `null` |
| C# | `ClaudeProjectID` | `null` | `Tags` | `null` |
| Go | `ClaudeProjectID` | `""` | `Tags` | `nil` |

Go uses two different empty values, an empty string for the project and `nil` for tags.

A tag value can also seem absent from every row when code reads it with another spelling. The spelling that rows show is the tag key as it's stored.

When only some rows lack a value, the explanation differs. A row that has a project ID but no tag value covers usage in a project that had no value for the tag when the usage occurred. If the project's tag was changed recently and the report shows the earlier value or none, check again later.